**Letting a Python agent read files through a local MCP server**

To let an agent built with the Python Claude Agent SDK read files and list directories through the Model Context Protocol (MCP) filesystem server, launch that server as a local process and permit two of its tools:

```python
from claude_agent_sdk import ClaudeAgentOptions

options = ClaudeAgentOptions(
    mcp_servers={
        "filesystem": {
            "command": "npx",
            "args": [
                "-y",
                "@modelcontextprotocol/server-filesystem",
                "/Users/me/projects",
            ],
        }
    },
    allowed_tools=["mcp__filesystem__read_file", "mcp__filesystem__list_directory"],
)
```

The last argument is a placeholder, so put a real directory from your machine there. This is a stdio server configuration, built from the `"command"` and `"args"` keys. TypeScript spells the surrounding options `mcpServers` and `allowedTools` and keeps the same two keys.